**Worked example: following one agent payment through the OnChainDiligence tools**

Suppose a developer runs an autonomous agent that is about to pay an external provider, and the developer uses the public OnChainDiligence MCP (Model Context Protocol) connector, listed in the Claude marketplace. The connector exposes three tools, and all three are read-only.

*Before execution.* The agent has a payment proposal. The tool for this stage is `inspect_payment`, which inspects a payment proposal.

*Fetching the record.* Later the developer wants the receipt. The tool `get_receipt` retrieves a public signed OCD receipt.

*Checking the record.* The developer then calls `verify_receipt`, which verifies a receipt proof. In this example the result is VALID.

*Reading the result.* A VALID result proves receipt integrity and authenticity under the verifier contract only. The developer can conclude that the receipt is intact and authentic on those terms. The result does not by itself prove that the payment was safe, that it was compliant, that it settled, or that the provider delivered the service. A report on this payment that said "the service was delivered, because the receipt is VALID" would claim more than the result supports.

*Sorting the findings.* The marketplace listing says OnChainDiligence helps answer three questions, and the developer can file each finding under one of them: what the agent was permitted to do, what the external provider claimed happened, and what verifiable evidence establishes afterward. The VALID result belongs under the third question, limited to the receipt's integrity and authenticity.